**Q: My MCP server's search tool works fine, so I was going to write the booking tool the same way. If a call fails, Claude can just try again, right?**

That reasoning breaks down for tools that change data, which are riskier than read-only ones. Picture a `book_room` tool calling a booking API. The API saves the booking and then times out before it replies. The tool gets no reply and treats the call as failed, yet the room is booked. If Claude tries again, the person ends up with two bookings.

An MCP tool that changes data needs three safeguards: an error message telling Claude not to retry when the outcome is unknown, a real error (`ToolError` in the MCP Python SDK), and annotations saying that the tool changes data.